**`init_script_sha256` and `init_script_size_bytes` (Claude Compliance API)**

These two optional fields of the `anthropic_cloud` config describe an Anthropic-hosted environment's init script, called the setup script in Claude Code, in activities from `GET /v1/compliance/activities`. `init_script_sha256` is the lowercase hex SHA-256 digest of the script's UTF-8 bytes, or the digest of the empty string when no script is set. It lets an auditor match the event to the live script. `init_script_size_bytes` is the script's size in bytes, 0 when none is set. The Claude Compliance API never records the script itself, and both fields may be absent on activities recorded before they were introduced.